**Review comments on a draft runbook for the Claude Enterprise security center**

The draft below describes how a team plans to monitor the security center, the Claude Enterprise page in Organization settings that compares Claude settings (called controls) with Anthropic's recommended configuration. Four lines need correction.

> "Someone copies the results into our security tools by hand."

Manual copying isn't the only option. With Compliance API enabled, the organization can read security center data programmatically and bring it into those tools. A change in a control's status also sends an event to the organization's activity feed.

> "Every control that isn't Passed counts as a failure."

There are four statuses, and only Failed means that the value doesn't match the recommendation. A Failed control comes with why it matters and where to change it. Not attested means that a person needs to confirm the control, and Shown for information means that it is reported, not judged. Passed means that it matches the recommendation.

> "A control that says 'Check manually' is a bug to report."

That label is expected. It appears when the setting lives outside Claude's admin settings, for example in a device management tool or in Claude Code managed settings, where the security center can't read it. The runbook should say to attest to the control, meaning to confirm it by hand.

> "When everything passes, we are certified."

Remove this line. The security center offers guidance rather than a guarantee, and neither the page nor its PDF report is a security certification. The runbook should also preserve the labeling that separates automatically checked results from manually confirmed controls.